**Arguments for `handle_item` in Python**

*What do I pass to `handle_item`, and where do the values come from? Claude Managed Agents, self-hosted, async Python.*

Iterate the environment's work queue with `async for` over `client.beta.environments.work.poller(...)`. Each `work` object it yields is a claimed item that supplies three of the five arguments: the work ID, the session ID and the work secret. The environment ID and environment key come from your own configuration.

```python
async for work in client.beta.environments.work.poller(
    environment_id=environment_id,
    environment_key=environment_key,
    block_ms=None,
    reclaim_older_than_ms=2000,
    drain=True,
    auto_stop=False,
):
    await client.beta.environments.work.worker(workdir="/workspace").handle_item(
        work_id=work.id,
        environment_id=environment_id,
        session_id=work.data.id,
        environment_key=environment_key,
        work_secret=work.secret,
    )
```

Here `client` is an `anthropic.AsyncAnthropic`, and `workdir` names the worker's working directory. When a webhook triggers this loop, run it as a background task.